To let Claude Code query a database through Bash while stopping the most common SQL writes, pair a subagent that has Bash access with a hook that rejects commands containing write keywords. Keyword matching does not catch every kind of write, so the database connection itself should use an account with read-only rights. Claude Code's database query validator example follows this pattern, and the subagent in it is named `db-reader`.